Linking again makes sense in two cases after the Verification Portal for Claude Platform verifies an Azure subscription without linking it, and neither applies if your customers use Claude through your product. One case is a subscription with no Claude model deployed: deploy one and relink in answer to “No Claude usage found in Microsoft Foundry for this subscription”, but go to your account team if a model was there already. The other case allows a single retry, with a repeat going to the account team: “Claude usage in this subscription is already linked somewhere else”.